**I heard SEP-3392 overhauled MCP extensions. Does my client need new negotiation logic?**

No. SEP-3392, the Model Context Protocol (MCP) process proposal created on 2026-09-25, leaves extension negotiation as it was. What it updates is the extension lifecycle first defined in SEP-2133. It introduces the Experimental, Beta and Stable stages along with promotion into the core specification, and it says which protocol changes each stage allows, who approves them, and what stability implementers can expect. Those are rules about how an extension matures, so the SEP itself gives you no reason to rewrite the code that negotiates extensions.